**Two email domains, one Claude organization**

Suppose a company has two email domains and wants both covered by single sign-on (SSO) in one Claude organization. If both are managed in the same Identity Provider (IdP), say Okta, the company can verify them both. If one domain is managed in Okta and the other in Google Workspace, verifying the pair within that organization is unsupported. The rule for Claude domain verification is multiple domains, but only one IdP per organization.